`PN-4471-B` and `PN-4471-8` differ only in their last character, a letter in one and a digit in the other. Making such look-alike strings distinguishable at a glance is why pages from the Claude for Manufacturing plugin set work order numbers and part numbers in mono, treating them as identifiers instead of prose. The rule, along with that pair of example part numbers, comes from the plugin's artifact style guide, `shared/artifact-style.md`.